**Q: I keep seeing Claude Science mentioned. What kind of work is it meant to take off a researcher's plate?**

According to Anthropic's Claude Science product guide, Claude Science was built to handle a scientist's most analysis-heavy work and repetitive workstreams. The guide names three kinds of labor that it takes on: assembling pipelines, wrangling databases and iterating on figures. The stated purpose is to redirect the scientist's time, so that it goes to making design decisions and interpreting results instead of to those three chores. In the division of labor the guide describes, Claude Science handles the assembly, wrangling and iteration, and the researcher concentrates on how the work is designed and what the results mean.